**One of our end customers needs to get to the Verification Portal. How do we generate a link for them?**

Call the Create Action URL endpoint of the Claude API's beta User Profiles API, putting the ID of that customer's user profile in the path:

```http
POST /v1/user_profiles/{user_profile_id}/action_urls
```

It creates a link that sends the profile's end customer to the Verification Portal. The profile ID is the one you received when you registered the customer with `POST /v1/user_profiles`. Take care not to confuse it with Create Enrollment URL, `POST /v1/user_profiles/{user_profile_id}/enrollment_url`, a separate endpoint whose link sends the end customer to the Verification Portal from Claude Platform on AWS.